Two access conditions apply before a user can run Westlaw research reports in Claude through the CoCounsel Legal plugin. The user needs a CoCounsel Legal subscription, and that user's account must have the MCP connector, the connection between Claude and CoCounsel Legal, enabled. Thomson Reuters is listed as the provider. These requirements are stated in the plugin's Westlaw Deep Research skill, whose identifier is `cocounsel-legal:deep-research`.